`client.beta.messages.create` with neither `thread` nor `betas` is the last resort in the Python pattern for message threads, the Claude Messages API beta that stores a conversation briefly. It is used when a conversation can't have a thread:

```python
reply = client.beta.messages.create(
    model="claude-opus-5-6", max_tokens=16000, cache_control={"type": "ephemeral"},
    system=SYSTEM,
    messages=history + new_messages,
)
```

`SYSTEM` is the system prompt, `history` is your stored copy of earlier turns, and `new_messages` holds the current turn. The entire conversation is uploaded on each turn sent this way.